A freelance bookkeeper handles the crypto books of several client companies. Before touching any configuration, he needs to be sure whose account he is looking at.

The tres-settings-management skill, part of the TRES Finance plugin for Claude Code, makes that its first ground rule. Before doing anything else, Claude is told to confirm which TRES organization the user is connected to by running this GraphQL query through the TRES MCP GraphQL API:

```graphql
query { admin { orgName } }
```

The `orgName` field holds the organization's display name. The skill then tells Claude to say "You're connected to {orgName}." with the returned name filled in. Since TRES resolves the organization from the auth token and needs no org ID, this message shows the bookkeeper which client's settings the session will read or change. If the name is not the one he expected, he sees it before any setting is read or modified.